A Claude Code plugin can end up with two names: one in its manifest (`.claude-plugin/plugin.json`) and a different one in the marketplace entry that lists it. Each is used in its own place. The name chosen in the marketplace entry is the one that the `enabledPlugins` setting uses, while the manifest's name serves as the namespace for the plugin's components. Anyone looking for such a plugin in `enabledPlugins` should therefore look for the entry name. This split is fixed and does not depend on the entry's `strict` value.